**Question:** What should my message list look like right after a paused compaction, if I follow Anthropic's pattern for retaining recent turns?

**Answer:** In the Python example for threshold compaction (beta header `compact-2026-01-12`), the list starts with an `assistant` message containing only the `compaction` block. After it come `messages[-3:]`, meaning the previous exchange and the current user message, with thinking blocks removed (`preserved_messages` here):

```python
messages_after_compaction = [
    {"role": "assistant", "content": [compaction_block]}
] + preserved_messages
```

Do this only when the block has a summary. Async tools add two exceptions: a tool call was still running at the block (its latest `tool_result` has `status: "running"`), or a kept message has a `tool_result` for a call from before the kept messages. In either case, keep your original list, append the response, and continue the request.